**Polling for completion of a batch in the Claude API**

To find out whether a batch of Message creation requests has finished in the Claude API, a client can poll, that is, ask repeatedly about the same batch. The call suited to this is a `GET` on `/v1/messages/batches/{message_batch_id}`, with the batch's identifier filled in. Because the call is idempotent, it can be repeated while waiting for completion. The Claude API names this operation Retrieve a Message Batch.

```
GET /v1/messages/batches/{message_batch_id}
```